**The `usage` object on a Managed Agents session**

`usage` reports cumulative consumption for a Claude Managed Agents session. It contains token counts, `server_tool_use` (counts of web search and web fetch requests), `list_cost`, and `active_seconds`. The `list_cost` value prices consumption at public list rates and has the shape `{amount, currency}`. Its amount is an integer string in minor units, meaning cents, so an amount of `"250"` is $2.50.